**Q: I heard the Claude API got some way to avoid resending the whole chat history. What is it, and when did it come out?**

That feature is called message threads. Anthropic announced it on November 2, 2026, as a public beta for API accounts. A message thread lets a client send only the new messages on each turn after the first request. Anthropic's changelog names two effects for long conversations and agent loops: the requests are smaller, and the time to first token is lower. Time to first token means the delay between sending a request and receiving the first piece of the model's output. The changelog entry is titled "Message threads send only new messages each turn."